**Replicas of the self-hosted Agent Proxy**

The self-hosted Agent Proxy for Claude Code, in public beta, runs in Kubernetes as a single replica or as several. Replicas can share one Agent Proxy key. A Claude Code session may be routed to any replica behind the Kubernetes Service or load balancer, so give every replica the same four things:

- the interception certificate authority (CA) and listener certificate
- the proxy settings
- the secrets file
- the request hook